A field geologist carries a phone on site and works at a laptop back in the office. She wants to know which device lets her hold a spoken conversation with Claude, and which lets her say a prompt aloud instead of typing it.

Claude has a separate feature for each, and Anthropic's Claude changelog entry of December 17, 2026 lists where each one works. Voice mode, for talking with Claude, works on Claude for iOS and Android, on Claude Desktop, and on the web. Dictation, for speaking prompts, works in Claude for iOS and Android.

For the geologist, the phone covers both needs, whether it runs iOS or Android. At the laptop, she can use voice mode through Claude Desktop or in a web browser. The entry names only the iOS and Android apps for dictation, so she would use her phone when she wants to speak a prompt.